Ten minutes after withdrawing Anthropic's permission to use the company's encryption key, a developer of a wedding-planning assistant sees a Claude request complete normally and assumes the change didn't save.

The result is consistent with how customer-managed encryption keys (CMEK) work. Disabling the key, or removing (revoking) Anthropic's access to it, can take up to 1 hour to apply, and requests in flight during that hour might still succeed. Once the hour has passed, requests fail. Within about an hour of the key being disabled, Anthropic can no longer decrypt the data that the key protects.

A success at the ten-minute mark therefore proves nothing, and the developer should check again after the full hour. To reverse the change, re-enable the key or restore Anthropic's access. Requests that failed in the meantime aren't retried, and retention periods don't pause while a key is disabled.